The 3D view for a protein's `.pdb` or `.cif` file is available in Claude without adding Claude Science, and that includes the Free plan. On a computer, selecting the file in the chat opens it. Commenting on the structure or converting it goes further and needs Claude Science added on a paid plan. Team and Enterprise plans must have **Artifacts** turned on, and in some organizations attached files open as text.